Counting threads became a habit for the developer of a localization service, whose lead agent hands each target language to a helper. She holds back a slot so that the lead can always ask a stronger model for guidance, and her counter treats every thread alike.

The reserved slot is unnecessary. In a Claude Managed Agents (beta) multiagent session, threads spawned for the advisor (the model that the primary thread consults mid-turn) are exempt from the 25-child-thread limit.

They still show up in the session's thread list, so her counter should skip them. An advisor thread has `parent_thread_id` set to the primary thread, and its `agent` field names the configured model. With Claude Opus 5.6 as the advisor, that field reads:

```json
{"type": "advisor", "model": "claude-opus-5-6"}
```